**Once a file has gone into the first request of a thread, can I clean it up? The server has the conversation now.**

Hold off on the cleanup. With Message Threads (beta header `message-threads-2026-08-12`), the Claude Messages API stores the conversation but holds its files by reference. The thread points to each file and depends on it still being there, so every file the conversation uses has to remain available.

This is easy to miss because continue requests send only new messages, and a file from an early turn no longer appears in what you send. It is still part of the stored conversation. Track the files across all turns and schedule their removal for after you've finished with the conversation.